The `agent` parameter (`Agent` in the C# and Go SDKs) of a deployment update moves a scheduled deployment in Claude Managed Agents (beta) to its agent's latest version. A scheduled deployment, which starts sessions on a cron schedule, runs one version of its agent and keeps that version even when the agent changes. Passing the same agent ID again in `agent` brings it up to date. In Python:

```python
client.beta.deployments.update(
    deployment.id,
    agent="agent_01ghi789",  # the same agent ID as before
)
```